**Handling group assignments in DataCamp through Claude**

A new group assignment starts with the tool `create_group_assignment`, and `add_member_to_group_assignment` is named for putting a member on it. Two further tools address retiring an assignment: `archive_group_assignment` for archiving and `delete_group_assignment` for deletion. Assignment management falls under team admin, so a user must authenticate first. These four tools are listed for the DataCamp plugin in the Claude marketplace.